**While paging through past events of a Claude Managed Agents session in Go, I see a tool call whose evaluated permission is `ask`, with nothing following it. It's old, so ignore it?**

Check two things first: whether a confirmation was sent for it, and whether it has a result. If the history shows neither, the call is still paused for your decision and must be answered after the reconnect. Answer it exactly as you would a paused call in the live stream, with allow or deny (deny when unattended):

```go
_, err := client.Beta.Sessions.Events.Send(ctx, session.ID, anthropic.BetaSessionEventSendParams{
    Events: []anthropic.BetaManagedAgentsEventParamsUnion{{
        OfUserToolConfirmation: &anthropic.BetaManagedAgentsUserToolConfirmationEventParams{
            ToolUseID: pendingID, // ID of the ask event found in history
            Result:    anthropic.BetaManagedAgentsUserToolConfirmationEventParamsResultDeny,
        },
    }},
})
if err != nil {
    panic(err)
}
```

To approve, use `anthropic.BetaManagedAgentsUserToolConfirmationEventParamsResultAllow`.